A new board member at a youth soccer charity proposes emailing every foundation in the state. More letters, he reasons, should bring more grants.

Justin Steele's experience on the funding side points the other way. Before co-founding Kindora, a Claude-based funder prospecting platform for nonprofits, Steele spent a decade at a major tech company leading one of its largest philanthropy teams. He oversaw nearly $700M in total giving across the Americas.

Program officers have specific priorities, and in Steele's description they only "want to talk to you if you're in my area of interest." Anthropic's Kindora case study adds that broad outreach rarely leads anywhere. Kindora works from the funder's viewpoint, evaluating fit as a program officer would, so that a small charity approaches the few funders worth pursuing.